**How can I check through the API whether zero data retention is on for a Claude Console organization?**

Call the Compliance API's effective organization settings endpoint, `GET /v1/compliance/organizations/{organization_id}/settings`, and look in the `settings` array for the entry named `api_zero_data_retention_enabled`. This Boolean setting is reported for Claude Console organizations, and it tells you whether Anthropic has turned on zero data retention for the organization.

Watch the scope of that answer. The flag describes the organization level, and its value might not apply to workspaces that have their own retention setting. A retention setting on an individual workspace isn't reflected in this response, so the flag alone doesn't establish how such a workspace is set up.